**Q: A participant changes their mind about stored samples years later. What does the clinical-trial-protocol skill say happens, and how long are samples kept anyway?**

Under the Section 10.4 guidance in Anthropic's clinical-trial-protocol skill (anthropics/healthcare repository), a participant may withdraw consent for future use at any time, and the specimens are destroyed on request. Data already generated from those specimens may be retained.

The skill sets no single storage period. Each protocol specifies a duration, with "Specimens stored for up to 15 years" and "indefinitely" given as examples, and a location, either a biorepository or a sponsor facility. Participants may be re-contacted for additional studies if they consented to that, and their contact information is kept separately from the specimens.